The editable parts of a Bundle in the Claude Tag API include the following:

- Instructions for Claude
- GitHub repositories
- Plugins that the Bundle loads
- Credentials for outside services
- Allowed and blocked domains

A Bundle is Claude Tag's named set of access for Claude in Slack channels and workspaces. The API is in beta and available to Claude Enterprise organizations only, and making changes requires an Enterprise Admin API key with the `write:claude_tag` scope.